**`display_name` on RBAC roles in the Anthropic PHP SDK**

`display_name` was added to RBAC (role-based access control) roles in version 0.55.0 of the Anthropic PHP SDK, released on 2026-10-06, and that release deprecated the roles' `name` field. Version 1.9.0 (2026-11-16) later extended the RBAC Role read endpoints by adding `source` and error codes.